**What fields does the outcome event take in Claude Managed Agents, and which can I skip?**

An outcome states what finished work looks like, so that the session iterates until a grader accepts the result. In Managed Agents (beta) you set one by sending an event whose `type` is `"user.define_outcome"`. The `description` string holds the task. The `rubric` holds the grading criteria and is required. You can skip `max_iterations`, an optional integer that defaults to 3 and cannot exceed 20. As a Python dict, with `RUBRIC_MD` holding your Markdown criteria:

```python
{
    "type": "user.define_outcome",
    "description": "Compile a CSV of product prices",
    "rubric": {"type": "text", "content": RUBRIC_MD},
    "max_iterations": 8,  # optional; default 3, max 20
}
```